**Where Claude Mythos 5.2 or Claude Opus 5.6 can finish a long turn across requests**

Both models can do so on the Claude API, on either variant of Claude Models on Google Cloud (Anthropic managed or Google managed), and on Microsoft Foundry (hosted on Anthropic). The same holds for Claude Opus 5.5, 5 and 4.8; Claude Sonnet 5.6, 5.5 and 5; Claude Haiku 5.5; Claude Fable 5.2, 5.1 and 5; and Claude Mythos 5.1 and 5. The feature is called Resumable Messages, and it's a beta of the Messages API (header `resumption-2026-10-08`). Other cloud platforms might cover fewer models.